The Anthropic Ruby SDK, the Ruby library for the Claude API, ships with comprehensive types and docstrings in three formats: YARD, RBS, and RBI. Its HTTP transport is `net/http`, which is part of Ruby's standard library. Connection pooling on top of that transport comes from the `connection_pool` gem.